"Connection verified, uploads covered," reads a status update from a developer at a sheet-music retailer, whose server is supposed to review scanned scores that staff attach in Claude. The second half of that claim has no evidence behind it.

The server is connected through Inference hooks, the Claude Enterprise feature that requests allow or deny verdicts from an AI security server; checking uploaded files is in beta. The developer ran **Test connection**, which sends one synthetic prompt and no file frame, the kind of request used for file checks.

A verdict from that test establishes that the server answered a prompt. It leaves open whether the server inspects file frames, and whether it accepts large request bodies. Both need separate verification, and file checks have their own switch, **Check files**. The accurate status is "connection verified, uploads untested."